# Claude Console or Admin API: where to add a customer's EFS key

Once a customer has created an encryption key for Enterprise Frontier Safeguards (EFS) and returned its details, a company on Claude Platform can register it in two ways. Both need the Organization Admin role and access to customer-managed keys. While EFS is in beta, talk to your Anthropic account team before you register a customer's key.

## Whichever route you take

Verify the owner first. Anthropic performs no ownership check on the key, and the party that owns it controls how your customer's data is encrypted. Compare the AWS account, Google Cloud project or Azure tenant in the returned values against your own records, or ask a contact you already trust.

## The Console route

Open the Data retention page, find **Encryption keys** and follow **Add key**. Select **Use this key exclusively for one of your customers**. A dialog box without that checkbox means this route is unavailable, so close it and switch to the Admin API.

## The Admin API route

Create and validate the external key, and include the customer's user profile ID in the request. The field name varies by SDK language:

| Language | Field |
| --- | --- |
| Default | `user_profile_id` |
| Java | `userProfileId` |
| PHP | `userProfileID` |
| C#, Go | `UserProfileID` |

Go no further than validation, and leave out the attach step.

This route carries an extra input rule. Reject any customer-supplied key value that contains something other than letters, digits, `:`, `/`, `.`, `-` or `_`. The `ant` CLI reads a value like `@.env` as a file name and transmits what is in that file.